JSON outputs (`output_config.format`) and strict tool use (`strict: true` on tools) are the two structured outputs features of the Claude API. Each can be used independently, and both can appear in the same request. When they are combined, Claude might call the tool first, which produces a `tool_use` block, or it might respond with the JSON, which arrives in a `text` block. Code that handles the response should check the type of each content block.